**What type each event has on a Bedrock thread stream**

Any of 39 kinds of event can appear when a client reads `GET /anthropic/v1/sessions/{session_id}/threads/{thread_id}/stream` with Claude Managed Agents (beta) on Amazon Bedrock. They include a user message (`BetaManagedAgentsBedrockUserMessageEvent`), a user interrupt (`BetaManagedAgentsBedrockUserInterruptEvent`) and a user tool confirmation (`BetaManagedAgentsBedrockUserToolConfirmationEvent`). The union covering every server-sent event from this endpoint is named `BetaManagedAgentsStreamBedrockSessionThreadEvents`.